MCP tunnels are on the list of capabilities that Claude Platform on AWS, the Anthropic-operated platform accessed through an AWS account, doesn't currently offer. As a result, the only MCP servers it supports are those exposed over the public internet. Two further items on that list are fast mode and OpenAI-compatible API endpoints. These are exceptions to the platform's general feature parity with the first-party Claude API.